To get reviews running on an organization's repositories, an admin has three things to do: switch the feature on in Claude Code settings, install the GitHub App, and pick the repositories. That is the starting procedure Anthropic gives for Code Review, its review feature that left research preview and is available to Claude Team and Enterprise organizations.